**What Claude Code's `telemetry` mod refuses from official plugins**

For a plugin the host holds as official, Claude Code's `telemetry` mod refuses three things: an event already named `tengu_…`, a property under a name the CLI reserves, in any letter case, and a Choice that names a model. A Choice is a string named together with the list it is chosen from, and under some reserved names only a Choice is refused. The refusal names the key that was sent. The mod uses the id of the copy that made the call, so another plugin with the same name is served, or refused, as itself.